"Where did this share price and company value come from?" a portfolio manager asks his junior analyst, pointing at two numbers in a report prepared ahead of a quarterly results call.

In the report template of the S&P Global plugin's earnings-preview-beta skill (anthropics/financial-services repository), both figures appear in the Valuation group of the appendix, and both are attributed to S&P Capital IQ. The current stock price is documented with a price call at daily periodicity, and the market capitalization with a capitalization call:

```
get_prices_from_identifiers(identifier='[TICKER]', periodicity='day')
get_capitalization_from_identifiers(identifier='[TICKER]', capitalization='market_cap')
```

`[TICKER]` is a placeholder for the company being previewed. The price row shows a value in the form $[XXX.XX], and the market cap row uses $[XXX.X]B. The analyst can answer by opening those two appendix rows, where the exact call is written out.